# Design Systems in Claude: Questions About Access and Sharing

A design system records a brand's colors, type and components so that Claude can build with them.

**Which plans include design systems?**
Pro, Max, Ultra, Team and Enterprise, all in beta. People on the Free plan don't have the feature.

**Who decides whether a Team or Enterprise organization has them?**
Its owners. They control the Design systems template, found under Organization settings > Artifacts.

**We just looked on our Enterprise plan and see nothing. Why?**
The template starts switched off on Enterprise. Whenever the Design system option is missing for someone on Team or Enterprise, that setting is the place to check first.

**Do I have to be an owner to make one?**
No. Anyone who has access can create a design system, use it and share it with specific people.

**Which sharing steps are reserved for owners of the organization?**
Two: sharing a design system with the whole organization, and making it the default. A designer who isn't an owner can build one and send it to three colleagues, but needs an owner to put it in front of everyone.

**What am I actually sharing?**
An artifact. A design system is a page that can be opened, edited and shared, and it shows up on the Artifacts page alongside the rest of your work.